**Async/await rule in the mcp-builder Node/TypeScript guide**

The Node/TypeScript MCP Server Implementation Guide is a reference file of the mcp-builder skill in Anthropic's anthropics/skills repository. It covers v1 of the TypeScript SDK (`@modelcontextprotocol/sdk`) and is meant only for projects that already depend on v1. Its rule on asynchronous code says to always use async/await for network requests and I/O operations. The form it labels good awaits the axios call and then returns the data:

```typescript
async function fetchData(resourceId: string): Promise<ResourceData> {
  const response = await axios.get(`${API_URL}/resource/${resourceId}`);
  return response.data;
}
```

The guide labels `.then()` promise chains as the bad form.